**Q: CodeRabbit plugin in Claude Code: how is the review output sorted?**

By severity level, in three groups. Critical findings cover security issues and bugs. Suggestions cover code improvements. Positive feedback covers the strengths of the code. A security issue in your changes would therefore be reported under Critical findings, an idea for improving a function would be reported under Suggestions, and a note on something done well would be reported under Positive feedback. The CodeRabbit plugin uses this arrangement for the AI-powered code reviews that it brings into Claude Code.